The `auto` permission policy in Claude Managed Agents lets a tool call pause for approval. The application's event loop, which reads the session's event stream, answers the paused call. If nobody is watching the run, the answer is `deny`. A loop must never respond `allow` to every paused call. In Python, the policy can be set for the whole agent toolset:

```python
{
    "type": "agent_toolset_20260401",
    "default_config": {"enabled": True, "permission_policy": {"type": "auto"}},
    "configs": [
        {"name": "web_fetch", "enabled": False},
        {"name": "web_search", "enabled": False},
    ],
}
```